A message thread, the beta mechanism by which the Claude Messages API keeps a conversation between requests, has two time limits worth knowing. The planning figure is 5 minutes: an application should expect the thread to expire that long after the last response that the API stored. The outer bound is 1 hour: the API deletes every thread no more than 1 hour after its last use. Threads are best-effort, so the application retains the full conversation itself.